The address api.pagespool.com is what Pagespool for MarkItDown connects to. Pagespool for MarkItDown is one half of a pair, and the other half is a component called pdf-token-saver. Both appear under "What's included" in the claude.com marketplace listing of the plugin that bundles them, which is PDF Token Saver.